Unless told otherwise, the MCP Inspector connects to a catalog server in the legacy protocol era, and a legacy connection pays no attention to the entry's per-request log level. On a modern connection, requests are stamped with a log level, `debug` when none is configured, and `off` is available too. The era is chosen in the server's entry with `protocolEra` (`legacy`, `auto` or `modern`), and the stamped level with `modernLogLevel`, for example `"modernLogLevel": "off"`.